**Q: Our QA reviewers score stereo call recordings after the fact, and they need to quote exact passages. How should I set up Zoom Scribe for that?**

Use batch mode, the job-based mode submitted through `POST /aiservices/scribe/jobs`. The `scribe` skill in the partner-built Zoom plugin for Claude recommends batch mode when transcripts must be generated offline for audits, QA scoring or archival search. It prefers two settings, each tied to a condition:

```
word_time_offsets=true
channel_separation=true
```

The first, `word_time_offsets=true`, is preferred when reviewers need precise excerpts. The second, `channel_separation=true`, is preferred for stereo call recordings. Your case meets both conditions, since the recordings are stereo and the reviewers quote exact passages, so both settings apply.